An escape-room venue emails the maker of its hint generator: the role it was given runs hints perfectly, so why can't it open the Claude Console? The role uses the per-customer isolation policy on Claude Platform on AWS. That IAM policy allows `aws-external-anthropic:*` on the venue's workspace ARN and, for API key authentication, `CallWithBearerToken` on `Resource: "*"`.

Opening the Claude Console takes the `AssumeConsole` action, and neither statement grants it. The wildcard appears to cover everything, but its statement is scoped to a workspace ARN, and `AssumeConsole` does not bind to one. The refusal is therefore expected behavior and not a broken policy. The developer should leave the policy as it is, because a role limited to one workspace should not have `AssumeConsole`.